**How do I store a plain API key, like a Notion key, for a Claude Managed Agents session?**

*I'm new to vaults. My agent calls the Notion API from its sandbox. What does the credential JSON look like?*

Use an `environment_variable` credential in a vault, the Managed Agents credential store. The sandbox sees only an opaque placeholder, and the real value replaces it when the request leaves. This is the shape:

```json
{
  "display_name": "Notion API key for sandbox",
  "auth": {
    "type": "environment_variable",
    "secret_name": "NOTION_API_KEY",
    "secret_value": "ntn_your-secret-here",
    "networking": {
      "type": "limited",
      "allowed_hosts": ["api.notion.com"]
    },
    "injection_location": { "header": true, "body": false }
  }
}
```

`display_name` sits at the top level, and everything else goes inside `auth`. You add the credential with `client.beta.vaults.credentials.create(...)`. This credential type needs Anthropic-managed egress, so it is not supported with self-hosted sandboxes.